**Who controls Claude Code fast mode in an organization**

Fast mode makes supported Claude models in Claude Code respond up to 2.5x faster in exchange for higher per-token pricing. In an organization, the place to enable it follows from the Anthropic product that the organization uses.

An API customer works in the Claude Console. There, an admin enables fast mode at **Capabilities > Claude Code**. A Team or Enterprise organization works in Claude AI, where an Owner enables it at **Organization settings > Claude Code** (claude.ai/admin-settings/claude-code). Team and Enterprise organizations have fast mode disabled by default, so members cannot use it until an Owner takes that step. When an organization hasn't enabled the feature, `/fast` replies "Fast mode has been disabled by your organization."

Claude Opus 5, whose fast mode is in research preview, adds a second condition for Console organizations: fast mode access must also be provisioned for the organization. An admin's switch alone is not enough for that model. While provisioned access is missing, fast mode requests on Opus 5 hit the fast mode rate limit and fall back to standard speed.

A separate control works in the opposite direction. Setting an environment variable disables fast mode in Claude Code entirely:

```bash
export CLAUDE_CODE_DISABLE_FAST_MODE=1
```

To summarize the roles: a Console admin or a Claude AI Owner grants the feature, provisioned access unlocks it for Opus 5 on the Console, and `CLAUDE_CODE_DISABLE_FAST_MODE=1` removes it.